**Q: Writing a cheat sheet for my team. How does each Anthropic SDK pick out the text in Claude's reply?**

The pattern is shared, and only the test changes. A reply message holds a list of content blocks. The Claude API quickstart loops over them and prints only the blocks that are text, using these checks:

| Language | Check | Text |
|---|---|---|
| Python | `block.type == "text"` | `block.text` |
| TypeScript | `block.type === "text"` | `block.text` |
| C# | `block.TryPickText(out var textBlock)` | `textBlock.Text` |
| Go | `block.AsAny().(anthropic.TextBlock)` | `textBlock.Text` |

Python and TypeScript iterate over `message.content`, while C# and Go iterate over `message.Content`. The Go check is a type assertion, used like this:

```go
for _, block := range message.Content {
	if textBlock, ok := block.AsAny().(anthropic.TextBlock); ok {
		fmt.Println(textBlock.Text)
	}
}
```